# Glossary for async tools on the Claude Messages API

Async tools let an application acknowledge a slow custom tool call at once and deliver the outcome later. They need no beta header of their own. Five terms describe the mechanism.

**Running result.** A `tool_result` block with `status: "running"`. When it is a call's first result, the call becomes async.

**Late result.** A further `tool_result` block for a call that already has a running result. It travels in the application's next `user` message and repeats the original call's `tool_use_id`, which is what ties it to that call. It is tool output and must be treated as untrusted, even when it echoes the job ID that the application issued.

**Final result.** The result that closes the call. A late result that is final needs no `status` field. Whatever the work emits afterward is discarded. The ended call and its first result remain in `messages` as long as a later result of that call is there.

**Wait answer.** The ordinary `tool_result` block that answers Claude's call to the `wait` tool. It can share a message with a late result:

```json
{
  "role": "user",
  "content": [
    { "type": "tool_result", "tool_use_id": "toolu_08", "content": "A result arrived." },
    { "type": "tool_result", "tool_use_id": "toolu_05", "content": "Job 31: build succeeded." }
  ]
}
```

Here `toolu_08` is the wait call and `toolu_05` is the earlier build call, now closed.

**Result content.** Running and late results take whatever `content` any `tool_result` block takes, with one exclusion: `tool_reference` blocks. A tool that returns those has to finish first and send them in one final result, as the call's first result.